**We already run sequences in Apollo. Can Claude enroll contacts in those, and can it report on how each one performs?**

Both are covered by the Apollo.io connector for Claude. It adds contacts to existing Apollo sequences, which are multi-step series of outreach emails, and it does so with the user's confirmation. For reporting, Apollo's listing in the Claude marketplace says the connector tracks sent emails, opens, and replies by sequence. A team with several sequences running could ask Claude to add a contact to one of them, confirm the addition, and later check how many emails that sequence sent and how many were opened or answered.